**I'd like to add a usage note to the documentation for the Claude Code dev container feature. Where should that text go?**

Put it in a `NOTES.md` file. In the anthropics/devcontainer-features repository, `src/claude-code/README.md`, which documents the `claude-code` Dev Container Feature, is a generated file. A note at its end says that it was auto-generated from `devcontainer-feature.json`, and the note links to that file at `src/claude-code/devcontainer-feature.json`. The same note directs contributors elsewhere for extra text: "Add additional notes to a `NOTES.md`." So the README comes from the feature's JSON file, and hand-written additions such as yours belong in `NOTES.md`.